`isError` is the flag that marks a failed tool call in a Model Context Protocol (MCP) client written in Kotlin. `mcp.callTool` returns a `CallToolResult`, and a failing tool sets `isError` on that result instead of throwing an exception. The client should check `result.isError` on every tool result and pass it to Claude by calling `isError(true)` on the Anthropic SDK's `ToolResultBlockParam` builder. Claude can then read the failure message and try something else.

```kotlin
ToolResultBlockParam.builder()
    .toolUseId(toolUse.id())
    .content(result.content.filterIsInstance<TextContent>().joinToString("\n") { it.text })
    .apply { if (result.isError == true) isError(true) }
    .build()
```